**Q: Is claude-for-legal's `/claim-chart` only for patents, as the name suggests?**

No. The skill, in the litigation-legal plugin, builds two kinds of chart and tells Claude to ask first which one the user wants. A patent claim chart maps claim limitations element by element and serves patent contentions, IPR (inter partes review) petitions or responses, and FTO (freedom-to-operate) charts. A civil element chart maps the elements of a cause of action or an affirmative defense against the evidence. That second type is meant for complaint plausibility checks, discovery planning, MSJ (motion for summary judgment) prep and order-of-proof outlines.